**Compaction in Claude Code**

Compaction in Claude Code produces summaries during a session, and a developer can direct it so that those summaries keep what matters. Directing compaction is one of the techniques for steering a long session. The Claude Academy course Claude Code in Action covers it next to plan mode, which scopes work, and the rewind menu, which course-corrects.